An application that never shows reasoning to its users may want the answer from a Claude API request to begin as early as possible while the model keeps thinking as much as before. Sending no readable thinking content over the stream can do that. The model completes all of its thinking regardless, and only the text after it may begin earlier. The control is the `display` field on the thinking configuration, set to the option that streams nothing readable. The thinking documentation lists the value and the models that support it.